**Q: Should a runbook cover what goes wrong, or just the path where everything works? What does Anthropic's Operations plugin recommend?**

Cover what goes wrong. The second tip in the plugin's `/runbook` skill is "Include failure modes", which it explains as what can go wrong at each step and what to do about it. The advice has two halves: name the possible failure, and give the response to it. It also applies step by step, not only to the procedure as a whole. The skill's template has a place for this, because every Procedure step ends with an "If it fails" line beneath its "Expected result" line.